The **Beta** badge and the **Beta token** are the two signs, on a research preview tunnel's page, that a Claude Enterprise organization has access to MCP tunnels. Look for them in **Organization settings > Tunnels** in claude.ai. Either one is enough to confirm access. If both are missing, request access to MCP tunnels from the Anthropic account team, because having taken part in the research preview doesn't grant it.